A freight-quoting service in Go sends all its requests through one shared helper. Two Anthropic-defined tools are on the roadmap, one of them for running calculations, and the maintainer needs to know whether both fit that single call path.

The two tools, code execution and advisor, sit on different sides of the Anthropic Go SDK. `CodeExecutionTool20260521Param` is non-beta and is sent with `client.Messages.New`. `BetaAdvisorTool20260301Param`, the advisor tool, belongs to the beta namespace and is sent with `client.Beta.Messages.New`.

| Tool | Struct | Status | Call |
|---|---|---|---|
| Code execution | `CodeExecutionTool20260521Param` | non-beta | `client.Messages.New` |
| Advisor | `BetaAdvisorTool20260301Param` | beta | `client.Beta.Messages.New` |

If the helper calls `client.Messages.New` today, it already suits code execution. Requests that use the advisor tool need a path through the beta call.